# Worked example: a daily cost breakdown with an unfamiliar workspace ID

A finance engineer at a Claude Console organization wants one week of daily cost, split finely. The cost endpoint of the Usage and Cost Analytics API (beta) accepts workspace, model, service tier, context window, inference geo, cost type and token type together in a single request. In Python:

```python
client = anthropic.Anthropic()

rows = client.beta.organization.analytics.cost.list(
    starting_at="2026-09-01T00:00:00Z",
    ending_at="2026-09-08T00:00:00Z",
    time_bucket_width="1d",
    group_by=[
        "workspace_id",
        "model",
        "service_tier",
        "context_window",
        "inference_geo",
        "cost_type",
        "token_type",
    ],
    limit=1000,
)

for row in rows:
    group = row.group
    print(
        f"{row.starting_at} {group.workspace_id} {group.model} {group.service_tier} "
        f"{group.context_window} {group.inference_geo} {group.cost_type} {group.token_type}: "
        f"{row.cost.amount}"
    )
```

Setting `time_bucket_width="1d"` produces daily rows, and it makes `ending_at` mandatory. Each row names its day in `starting_at`, its dimension values under `group`, and its cost in `cost.amount`.

To label the output, the engineer matches each `workspace_id` against the result of List Workspaces. One `wrkspc_` ID has no match. The likely cause is the default workspace: in a Claude Console organization it has a `wrkspc_` ID of its own, just as other workspaces do, and its rows carry that ID. List Workspaces, however, omits the default workspace unless the call includes `include_default=true`.

There are two ways to resolve the gap. The engineer can repeat the listing with `include_default=true`, or send the unmatched ID to Get Workspace, which answers with `"name": "Default"` when the ID belongs to the default workspace. Once confirmed, that ID works as a filter like any other, so passing it in `workspace_ids[]` narrows a later report to the default workspace alone.